**No review appeared on a draft or fork pull request**

A GitHub pull request that is still a draft, or that comes from a fork, gets no review on its own even when the repository has Claude's managed review service turned on. Claude Code Review passes over both in its automatic reviews. The way to get one is a comment command, a short instruction posted as a new pull request comment:

```text
@claude review
```